**Scoring set-valued search answers with a model as judge**

A DeepSearchQA-style question can have a set of items as its correct answer, called the gold answer. The Claude Cookbook's agentic search harness for the Messages API (Python SDK) scores such questions with a second model acting as judge. The judge receives three things: the question, the gold answer and the text that the agent placed between `<result>` tags. It reports which gold items the answer contains and which additional items it names that are outside the gold set. Precision, recall and F1 are calculated from those two lists.

The grader prompt wraps its inputs in XML tags and fixes the shape of the reply:

```
Your task is to evaluate whether a given response arrived at the correct answer.
Question: <question>{question}</question>
Correct answer (type: {answer_type}): <correct_answer>{answer}</correct_answer>
Response to evaluate: <response>{response}</response>
For each expected answer item, indicate whether it appears in the response.
Then list any answers in the response that are NOT in the correct-answer list.
Wording does not need to match exactly.
Reply in this exact XML format:
<evaluation>
<explanation>one sentence</explanation>
<correctness_details>
<item answer="expected_item_1" correct="true|false"/>
</correctness_details>
<excessive_answers>
<item>extra_item_if_any</item>
</excessive_answers>
</evaluation>
```

Two choices determine whether the resulting scores can be trusted. The first is what the judge reads. A full agent response carries planning prose and summaries of searches, and handing all of that to the judge raises both false positives and false negatives. The harness therefore isolates the final answer with its `extract_result_tag()` helper.

The second choice is who judges. The harness sets `GRADER_MODEL = "claude-opus-4-6"` and leaves it there whichever model is being tested (`claude-sonnet-5-5` in the cookbook's configuration). If each model under test graded its own answers, scores from different models could not be compared.